Getting a bundled local MCP server to its users involves two steps: the developer signs the `.mcpb` file for distribution, and the file is installed by being dragged onto Claude Desktop. For a bundle stored at `dist/local-files.mcpb`, the build-mcpb skill in the anthropics/claude-plugins-official repository handles the signing with the `sign` command of `@anthropic-ai/mcpb`:

```bash
npx @anthropic-ai/mcpb sign dist/local-files.mcpb
```